# Test plan: mocked failures for a Claude Tag API client

A client for the Claude Tag API (beta, Claude Enterprise organizations only) should be tested against these simulated responses. If it is built on an SDK or the `ant` CLI, install the latest version before running the suite.

| # | Mocked response | Expected client behavior |
| --- | --- | --- |
| 1 | Error body with `error.details.error_code` | Chooses the handling by that code |
| 2 | Error body without a code | Chooses the handling by HTTP status |
| 3 | `409`, no code | Reads the resource again, and resends only if the change is still needed |
| 4 | `409` with `slack_channel_set_up_settings_conflict` | Reports that the channel might be set up |
| 5 | `409` on a reply mode change, channel shared across Enterprise Grid workspaces | Reads the channel to see whether the change took effect |
| 6 | `503` on a request that adds a domain entry | Resends it unchanged with exponential backoff and stops at a retry limit |
| 7 | `500` on the same request | Behaves as in case 6 |
| 8 | `503` on Bundle creation, or on a Bundle's repositories or plugins | Doesn't use the plain resend |

**Cases 1 and 2.** Errors follow the standard Claude API shape, and the code can appear where one status has several causes. The parser must accept its absence.

**Case 3.** The API returns this when something else changed or removed the resource while the request ran. Don't write a test that expects `409` for a change that finished between the client's read and its write, because the API doesn't return one then.

**Cases 4 and 5.** These are the only two exceptions to the rule that a `409` leaves all requested changes unmade.

**Cases 6 and 7.** A `503` is usually temporary, and a `500` is an internal error.